**Q: Our telemetry destination in the Claude API is set to `all` workspaces. I figured I could drop one noisy workspace by calling the remove-workspace endpoint, but I get a 400. What am I doing wrong?**

That endpoint can't act on this destination. `DELETE /v1/organizations/telemetry_destinations/{destination_id}/workspaces/{workspace_id}` removes an entry from a destination's workspace list, and a destination whose `workspaces.type` is `all` has no such list. The API therefore responds with 400.

The call works on destinations that keep a list. Removing a workspace from an `include` list stops its spans from going to the destination, while removing it from an `exclude` list starts them. Your error handling can tell the two failure cases apart by status code: 400 is returned for an `all` destination, and 404 is returned when the workspace isn't on the list.